Slack defaults are the organization-wide Claude Tag values set in claude.ai. A Claude Tag Bundle, meaning a named set of access such as connectors and repositories, can be attached to them. That attachment doesn't appear when the Claude Tag API (beta, Claude Enterprise organizations only) lists the Bundle's targets, because targets cover only channels and workspaces. An auditor who needs to know whether a Bundle is attached to the Slack defaults must check claude.ai.